**An audit of our Claude eval came back with cases marked `gold_suspect`, `ambiguous`, `answerable_from_memory` and `other`. What do those mean?**

Those flags come from a per-case auditor, a model call that inspects a single eval case for defects. The first three concern the case itself:

- `gold_suspect`: the reference answer looks wrong, incomplete or arguable.
- `ambiguous`: two careful experts could reasonably disagree on the correct answer.
- `answerable_from_memory`: a well-read model could answer without doing the intended work.

`other` is the catch-all. It covers anything else that would make the case's result misleading and that no named flag describes. The auditor gives a one-line reason with every flag it raises, so read that reason to see what it noticed in each case.